**Briefing: Three Common Pitfalls When Ingesting Zoom Cloud Recordings**

The Zoom plugin for Claude, kept at `partner-built/zoom-plugin` in Anthropic's knowledge-work-plugins GitHub repository, has an example in its rest-api skill named "Recording Pipeline (Webhook -> Download -> Store)". Its purpose is the automatic ingestion of Zoom cloud recordings once meetings are over. The example lists three common pitfalls for anyone building such a pipeline.

**A missing bearer token.** The first mistake is to follow a recording's `download_url` without attaching a bearer token, the credential that goes in a request's Authorization header. According to the example, `download_url` often requires that header, and so recording files should be downloaded with authenticated requests.

**Unhandled redirects.** The second mistake concerns the same URL. A request to `download_url` may be answered with a redirect response, meaning the server sends the client on to a different address. The example lists not handling these responses as a pitfall separate from the missing token.

**Expecting the recording too early.** The third mistake is about timing. A developer may assume that a cloud recording can be retrieved immediately after the meeting ends. The example warns against that assumption and gives processing delays as the reason.

Two of the three pitfalls therefore arise at the moment of download and involve `download_url`. The remaining one concerns when the recording becomes available in the first place.